An hour into a Claude Code session, a game developer named Tomasz wants to move to his tablet, but he no longer has the web address for the session at hand. His usual fix is to quit and start over just to get a new link.

Restarting isn't needed. His interactive terminal session is already connected through Remote Control, the Claude Code feature that makes a session on his machine reachable from claude.ai/code or the Claude app. Running the same command a second time opens a status panel:

```text
/remote-control
```

The panel shows the session URL and a QR code for connecting from another device. It also lets him disconnect Remote Control while the local session keeps running, which suits the end of the evening, when he is back at his desk and only wants the terminal. The short form `/rc` runs the same command.